After retiring a sign-in rule for an old CI system, a release manager wants to note which outside identities the rule let in and which account they acted as on Claude Platform.

Two nested objects answer this. In the example response of the Claude API's beta Archive Federation Rule endpoint (`POST /v1/organizations/federation_rules/{federation_rule_id}/archive`, requiring an `org:admin` OAuth token), the federation rule includes:

```json
"match": {
  "audience": "audience",
  "claims": {
    "foo": "string"
  },
  "condition": "condition",
  "subject_prefix": "subject_prefix"
},
"target": {
  "service_account_id": "svac_01SDCCSbTxrXDpWc1phhtcfK",
  "type": "service_account",
  "service_account_name": "service_account_name"
}
```

A federation rule binds an external OIDC identity to Anthropic: it evaluates the match conditions and mints an OAuth access token for the resolved target. She reads `audience`, `claims`, `condition` and `subject_prefix` from `match`. From `target` she reads `type` (here `service_account`), `service_account_id` and `service_account_name`.